The `--scope "org:admin"` option of `ant auth login`, passed in place of `--admin`, is how the `ant` CLI gets an access token that isn't scoped to a workspace, which suits the organization webhooks endpoints of a Claude Console organization. Pair it with a separate profile name, such as `webhooks`, and use that name in both the login and `ant auth print-credentials` commands. A person needs the admin role for this sign-in.

```bash
unset ANTHROPIC_API_KEY

ant auth login --profile webhooks --scope "org:admin"
export ANTHROPIC_AUTH_TOKEN=$(ant auth print-credentials \
  --profile webhooks --access-token)
```